"Turn a mockup into a working prototype" is a two-step entry in the Claude Code prompt library. First provide the mockup image by pasting it, dragging it in, or @-mentioning it. Then send the prompt:

```text
here is a mockup. build a working prototype I can click through, matching the layout and states shown
```

The wording asks for something clickable that follows both the layout and the states visible in the image.